Steps 3 to 5 of Sign in with Claude (beta) are the code exchange, ID token validation, and account creation or linking. When a sign-in is completed on the device that started it, their location follows the client type. A public client, which has no client assertion, runs them in the app. A confidential client runs them on its back end: the app sends over the code, code verifier, `nonce` and redirect URI, and the back end returns its session in the response body, not as a cookie.